# How to Roll Out Tool Definition Fixes for Claude Opus 5.6

Two Claude Opus 5.6 rules can force edits to an agent's tools, and a third rule decides when those edits can ship.

1. **Inspect MCP server names.** The MCP connector links a request to MCP servers by name. A short name built from ASCII letters, digits, hyphens and underscores can stay. Test every other name, because Claude Opus 5.6 returns a 400 error for some that Claude Opus 5.5 accepts. The colon in `localhost:8080` is enough to fail. Rename any server whose name the API rejects.

2. **Clean the schemas.** Under strict tool use or structured outputs, most keywords outside JSON Schema get a 400 error from Claude Opus 5.6. Remove or replace keywords such as `nullable`, even if Claude Opus 5.5 accepts them.

3. **Ship the edits in new conversations.** When a thinking block (the model's earlier reasoning) is sent back, the API verifies that the system prompt, tools and messages preceding it are unchanged. By default, a Messages API request to Claude Opus 5.6 that fails this check gets a "bound to a different conversation" 400 error, although the identical request might succeed on Claude Opus 5.5.

4. **Watch for edits you didn't intend.** A change in an MCP server's tool list can fail the same check, and so can dropping an empty thinking block from the history.

5. **Retest the tool loop.** Claude Opus 5.6 combines server tool calls and client tool calls in a single response more often than Claude Opus 5.5 does. An agent that offers both kinds should confirm that its loop handles such a response.